A hackathon mentor starts an agent session from her laptop and sees a warning scroll past about bytes and strings. Her team assumes the launch failed and wants to try again.

They are running Anthropic's riv2025-long-horizon-coding-agent-demo, an archived and unmaintained repository built for the AWS re:Invent 2025 demo. Its LEARNINGS.md file records that the streaming response parser in `invoke_agent.py` throws this message around the `invoke_agent_runtime` call:

```
Warning: Error processing response stream: a bytes-like object is required, not 'str'
```

LEARNINGS.md attributes it to a bug in the boto3 streaming event handler, a mismatch between bytes and str. The file labels the issue cosmetic and calls the warning "misleading but harmless". It does not affect whether the session on AWS Bedrock AgentCore starts, because the invocation returns HTTP 200 and the container runs asynchronously. The warning alone therefore gives the team no reason to think the launch failed.